A staffing agency's pipeline stamps a month of Claude costs as "locked" once two tests pass: the per-project rows sum to the total, and the response's refresh timestamp falls after the last day of the month. Locked months are never fetched again.

Neither test proves that a month is complete. The Usage and Cost Analytics API (beta, header `analytics-usage-cost-2026-08-24`) has no fixed date that marks a month as final, since usage and cost can change later under its data freshness rules. A month can be incomplete even when its rows add up and `data_refreshed_at` (Java, PHP: `dataRefreshedAt`; C#, Go: `DataRefreshedAt`) is after the month's end. The pipeline should treat changes to past months as expected and request those months again instead of freezing them.